**Who archives a workflow run's threads**

The server handles archiving of the threads in which a workflow run's agents work, so a Claude Managed Agents client needs no cleanup step for them. Managed Agents is in beta under the header `managed-agents-2026-04-01`. If your code tries anyway before the run has ended, an idle run blocks the request just as a running one does. The exception is a thread that the server archived earlier. In every other case during an open run, the response is a 400 whose `error.details.error_code` is `"workflow_run_open"`.